**What belongs in the tool description?**

*Experienced with direct tool use, where I only ever documented the inputs. Anything to change for tools invoked from Claude's scripts?*

Document the output too. In programmatic tool calling on the Claude API (code execution tool `code_execution_20260120` or later), Claude deserializes your results in code, with lines such as:

```python
file_info = json.loads(await get_file_info({"path": path}))
if file_info["size"] < 10000:
    content = await read_full_file({"path": path})
```

This code depends on the result being JSON with a numeric `size` field, so spell out the JSON structure and field types in the description. Two more habits help. Return structured data, since JSON and other machine-readable formats work best for programmatic processing. Keep responses concise as well, returning only the necessary data to minimize processing overhead.